**Checking on MCP servers and recovering a dropped one**

An MCP server used by a Python Agent SDK session may fail or become disconnected. To see where every configured server stands, request an `McpStatusResponse` from the `ClaudeSDKClient` with `get_mcp_status()`. To make another connection attempt for a server in either of those states, give its name to `reconnect_mcp_server()`.

```python
from claude_agent_sdk import ClaudeSDKClient


async def retry_server(client: ClaudeSDKClient, server_name: str) -> None:
    status = await client.get_mcp_status()
    print(status)
    await client.reconnect_mcp_server(server_name)
```